The single agent loop kit (anthropics/single-agent-loop-kit) has two kinds of cost. Its audit reads code and costs what a Claude Code session costs. Its eval runs call the user's model for every task, rep (repeat run) and version. For that reason the single-agent-loop skill, the part of the kit copied into the user's agent repo, asks before every paid run and gives a token estimate based on runs it has already measured. The README recommends starting with ten tasks and two or three reps.